**Q: My kitchen faucet has been dripping for weeks, and we're also thinking about redoing the backyard next spring. I assumed the Thumbtack plugin for Claude only covers small repair jobs, so I'd need to look elsewhere for the yard. Is that right?**

No, the Thumbtack plugin isn't limited to small repairs. Users can ask questions about three kinds of home work, namely repairs, maintenance and improvements, and get matched with local pros, meaning professionals in their area. Thumbtack's listing in the Claude marketplace puts its range this way: "From leaky faucets to landscape design, we've got pros for every home project." Both of your jobs match the examples it names, since the drip is a leaky faucet and the backyard redo may call for landscape design. The "every home project" claim is Thumbtack's own.